**Automatic except for Data Tables**

Automatic except for Data Tables is an Excel calculation option that skips data tables and nothing else. Ordinary formulas go on recalculating after every change while it is selected. It therefore does not pause recalculation when Claude for M365 makes large formula changes. For that purpose, open the Formulas tab and select Calculation Options, Manual, then press F9 when Claude is done, since results remain out of date until then.